The callback handler of a newsletter-writing app rejects every approved connection. Its author compared the issuer in the redirect with `https://auth.claude.com`, the host he had been calling, and now he is tempted to delete the check.

The check should stay, with a corrected value. After a person approves in Claude Platform OAuth, a beta service, `auth.claude.com` redirects the browser to the app's `redirect_uri` with three query parameters:

- `code` is the authorization code, which the app exchanges at `https://auth.claude.com/v1/oauth/token`.
- `state` echoes the value the app sent, and the app must confirm that the two match.
- `iss` is `https://identity.anthropic.com/users`, a different host from the one the endpoints use.

His handler must confirm both that `iss` is present and that it equals that URL, so a callback with no `iss` fails the check as well.